**So Claude in our Slack refused my message with a blocked-by-policy notice. A coworker mentioned some restart command. Do I just fire that off?**

There's one step before it. With Claude Tag in Slack, a denial from Inference hooks (your Claude Enterprise organization's AI security server allowing or denying prompts) is cleared in this order. First, edit the denied Slack message, or delete it if it's a reply. Second, send this on its own:

```
@Claude !restart
```

Post it where Claude was answering, meaning in that thread or at the top level of the channel.

The order matters because the new session rereads the messages that are still in Slack. Restarting before you edit or delete would bring the denied content back in.